Zero Data Retention (ZDR) for Claude Code is an arrangement available to qualified accounts on Claude for Enterprise. With ZDR enabled, the prompts and model responses generated during Claude Code sessions are processed in real time, and Anthropic does not store them after the response is returned. There is one exception: Anthropic may still retain this content where that is needed to comply with law or to combat misuse.